The Samples Validation Summary in the contact-center skill of the partner-built Zoom plugin for Claude includes a note about the iOS side of the Zoom Contact Center SDK. It reports that a deprecated error callback still appears in older samples and documentation. The note sits among the summary's contradictions and drift signals, the list of places where Zoom materials disagree or lag behind.